Automatic management of long conversations in Claude works by summarizing earlier messages as context limits are approached. It applies to users on paid plans with code execution enabled. Because of it, most of these users rarely run into length limit errors, the errors shown when a message exceeds the maximum input length, during normal use. The full chat history is preserved, so Claude can still reference it after summarization.